Before moving a summarized conversation to a cheaper model, ask two questions. Does the target support the beta `compact-2026-09-04`? If so, it will accept the summary. Can the target read the thinking in the turns that were left unsummarized? That thinking verifies only when the answer is yes. The first question concerns the `compaction` block of Claude API on-demand compaction, and the second concerns the turns kept behind it.